Two similarly named organization settings should not be confused: the Claude Design setting, and the setting that lets members create the built-in Artifact type called Design. They are separate. When the second one changes, the Claude Compliance API (`GET /v1/compliance/activities`) lists the change in a `ClaudeOrganizationSettingsUpdated` activity's `updates` array as an `ArtifactTypeDesignEnabled` object with type `artifact_type_design_enabled`.